A QA tester on a travel booking team has two jobs today. One is a general look for anything going wrong on the site. The other is a single stubborn bug that one customer hit on one page. She wonders whether to phrase both requests to Claude the same way.

The LogRocket plugin listing for Claude Code advises different approaches. For open-ended investigation, she should use natural language, and the plugin will route the request to the right tool. For targeted debugging, she should be specific about URLs, user identifiers, time ranges and custom events, because that gets more precise results. So the general sweep can be a loose question, while the stubborn bug calls for the page address, the customer's identifier, the hours involved and any custom event names.